A marketing-site review tool lets Claude look at landing pages. Its result builder assumes that every browser action yields a string, and the developer is stuck on how to hand back a captured picture.

In the browser use tool (`browser_toolset_20260801`) on the Claude API, the `content` of a `tool_result` may be either a string or a list of content blocks. Member tools, the toolset's individual operations, differ in what they return: `navigate`, `read_page`, `left_click` and `type` answer with text, and `screenshot` answers with an image block of the viewport. In Python:

```python
def capture_screenshot(png_base64):
    return [
        {
            "type": "image",
            "source": {
                "type": "base64",
                "media_type": "image/png",
                "data": png_base64,
            },
        }
    ]
```

Here `png_base64` is the base64-encoded PNG that the application captured. The returned list becomes the result's `content`.